A systems administrator is about to create the first Claude Code managed settings on a shared build server, an SSH host where an engineer runs Code sessions from Claude Desktop on third-party (3P). Her draft holds a single key, `cleanupPeriodDays` set to `36500`, so that Claude Code's cleanup keeps the engineer's sessions.

The draft needs a second key. Claude Desktop on 3P supplies a managed policy to Claude Code, and new managed settings can replace that policy, including the sandbox. Where a device, SSH host, or WSL distribution has no Claude Code managed settings yet, the settings that the administrator creates also set `parentSettingsBehavior` to `"merge"`. With that value, Claude Code still applies the managed policy that Claude Desktop supplies. She deploys both keys together, and repeats this on each device, host, or distribution of that engineer that has no managed settings so far.